Exporting a Claude artifact, an output created with Claude such as a deck, design or doc, produces a file that matches what was made. A deck exports to .pptx or .pdf. A design exports to .pptx, .pdf or .html. A doc exports to Google Docs or .docx. Decks, designs and docs are paid-plan experiences. Any artifact can also be copied or downloaded directly from the artifact window.